Running out of output tokens or server time need not be the end of a streamed Claude response. On a Messages API request with the Resumable Messages beta enabled, reaching `max_tokens` or the server timeout closes the stream with a stop reason, and the client then checks whether it was given a way to pick up again. Be ready for one alternative, since the timeout can produce a `timeout_error` instead. What permits resuming is a resumption token, found in the `message_delta` event when one is present.